**Measuring a prompt from the command line**

You can find out how many tokens a prompt uses from a shell, without creating a Message. Build a JSON body that names the conversation and the model, include optional parts such as a system prompt, thinking settings or tools, and set the `Content-Type`, `anthropic-version` and `Authorization` headers. Then post it to the Claude API's beta token counting endpoint, `/v1/messages/count_tokens`:

```bash
curl https://api.anthropic.com/v1/messages/count_tokens \
    -H 'Content-Type: application/json' \
    -H 'anthropic-version: 2026-10-21' \
    -H "Authorization: Bearer $ANTHROPIC_API_KEY" \
    -d '{
          "messages": [{"content": "Hello, world", "role": "user"}],
          "model": "claude-opus-5-5",
          "system": [{"text": "Today'\''s date is 2024-06-01.", "type": "text"}],
          "thinking": {"type": "adaptive"}
        }'
```